**Q: How do I switch on background MCP calls in Claude Managed Agents?**

Turn on async tools at the moment you create the session. The setting is named `async_tools`, and the value to give it is:

```json
{"type": "enabled"}
```

That is the starting step Anthropic gave when it announced the MCP Tasks beta on December 9, 2026. With async tools on, an MCP server can run a long call as an MCP Task, meaning a background job of up to 24 hours during which the agent carries on working and answering your messages. It works with servers that support the MCP Tasks extension and protocol version 2026-07-28.